At a food bank, volunteers use a small Python tool that streams weekly menu ideas from Claude Opus 5.6. When it fails, they phone the coordinator to ask whether to try again now, wait, or report a problem. The tool should answer that itself.

The Claude API's Python SDK raises distinct exceptions for these cases. Put `try:` around the entire `with` block and catch each one:

```python
try:
    with client.messages.stream(
        model="claude-opus-5-6",
        max_tokens=64000,
        messages=[{"role": "user", "content": "Suggest menus using lentils"}]
    ) as stream:
        for text in stream.text_stream:
            print(text, end="", flush=True)
except anthropic.APIConnectionError:
    print("\nConnection lost. Please retry.")
except anthropic.RateLimitError:
    print("\nRate limited. Please wait and retry.")
except anthropic.APIStatusError as e:
    print(f"\nAPI error: {e.status_code}")
```

A lost connection means retry, a rate limit means wait first, and the last branch prints `e.status_code`, a number volunteers can pass on.